The `agents->create` call of the Anthropic PHP SDK, written in full as `$client->beta->agents->create()`, provisions a Claude Managed Agents agent from code. It is meant for cases where agents must be provisioned programmatically. In production, the call belongs in setup. It should not appear in the request path, meaning the code that runs for each incoming request, because agents are persistent and one stored ID can be reused.

```php
// Setup: run once
$agent = $client->beta->agents->create(
    name: 'Coding Assistant',
    model: 'claude-opus-5-6',
);
echo $agent->id;
```